The legal-clinic draft skill in Anthropic's claude-for-legal repository makes a jurisdiction assumption: each draft follows the state, court and local rules set in the clinic's CLAUDE.md configuration file. The skill warns that caption format, service requirements, page limits, filing windows and substantive rules vary materially across jurisdictions, and even between courts in the same state. If a matter is in a different court or a different state, the student should confirm with the supervisor before relying on any format, deadline or argument in the draft.